**I just got off a long sales call, and I always forget to write things up afterwards. If I hook Attio up to Claude, can it help with the notes and the reminder to chase the client next week?**

According to the Attio listing in the Claude marketplace, it can help with both. The listing says the integration lets you log notes from calls and meetings, and it lets you create follow-up tasks with deadlines, which suits a reminder for next week. A third ability appears in the same sentence: tracking engagement history. The integration's tool list includes `create-note` for notes and `create-task` for tasks, so the write-up and the follow-up can both go into your Attio CRM from Claude.